**Q: Is there an official way to hook Claude up to Greenhouse, and how much of the recruiting system does it reach?**

Yes. The Claude marketplace has a Greenhouse listing that presents the official Greenhouse MCP server, the connector that gives Claude tools for working with Greenhouse data. According to that listing, the server connects Claude to your entire Greenhouse recruiting workspace and offers more than 150 tools to search, analyze and update hiring data in plain language. The listing groups those tools into seven areas: candidates and prospects, applications and pipeline, jobs and job posts, interviews and scorecards, offers and approvals, organization setup, and reporting and compliance.